Google Cloud credentials replace the Admin API key when the usage endpoint of the legacy Usage and Cost API is called on Claude Models on Google Cloud (Anthropic managed). The request goes through the organization-level base URL. Among the predefined IAM roles, `roles/claude.admin` alone permits this call. The usage endpoint is also the only Usage and Cost API endpoint offered on that platform.